`tool_use.input` values, tool-result text, image bytes and interior whitespace are all compared by the Claude API's preserved-thinking check, so a difference in any of them is an edit to the conversation. The same holds for every other difference outside the ignored cases, which include `cache_control` markers, key order and tool order. On supporting models such as Claude Mythos 5.1 and Claude Haiku 5.5, an edit loses the reasoning after that point (`drop_block`) or fails the request (`error`).